An unwanted edit or replacement of a Cowork plugin that you uploaded can be undone if your organization deploys Claude Desktop with its own model provider. Each such change preserves the prior version, with as many as 20 kept. They last only as long as the plugin does, since removing it also removes them. Find them on the plugin's **Files** tab and restore one with **Roll back**.